Alerts at a game studio keep tagging the team listed as code owner, even when a different group has always done the fixing. The engineering manager wants a reliable answer to "who gets mentioned?" Anthropic's On-Call Kit handles this with the routing tree in `ONCALL.md`, a table that maps each failure class, such as test failures or runner infrastructure, to an owner group.

The setup's Mine phase drafts the tree from CODEOWNERS crossed with who actually responded to past incidents. Where the two disagree, the team settles it in the Interview phase. Every group handle must be real. One row is fixed in the template: anything company-blocking goes to the escalation handle, marked "escalate immediately". The policy has Claude mention an owner only when the tree names one for the diagnosed class (CLAUDE.md rule 12).